# Two kinds of name collision in the Plugins API

The Plugins API is available to Claude Enterprise organizations only, not to Claude Console organizations or to organizations with HIPAA readiness enabled. It can refuse a write with status 409 over two unrelated names. The field `error.details.error_code` tells them apart.

**The plugin's own name.** `plugin_name_taken` says that the marketplace already holds a plugin of that name. `details.plugin_id` points at the holder, and the holder is not necessarily yours. Fetch it with `GET /v1/organizations/plugins/{plugin_id}` and read `created_by`. A plugin that an API key created shows that key as an `api_actor` carrying its `apikey_` ID, the same actor that the Compliance API Activity Feed attributes the key's writes to. The value is `null` when no creator is recorded. Add versions to the holder only if it is the plugin you set out to update. Choose a different name when it is another plugin, or when the error has no `plugin_id`.

**The name of a skill inside the plugin.** `skill_name_taken` concerns a plugin in the library marketplace, the marketplace that the first upload creates. One of the plugin's skills shares a name with an organization skill, and `details.skill_name` says which. There are two ways out. You can retry with an upload or a version that has no skill of that name, or you can remove the organization skill in claude.ai.

The list of codes is open, and more might be added. A client that meets a 409 with an unfamiliar code should handle it as it handles any 409, not fail on the unknown string.